**Sizing storage for self-hosted Claude Managed Agents. Will file uploads bloat the database?**

File contents don't go into the database. When you turn on the Files API, the self-hosted server splits each file's data across two places:

| Location | What it holds |
| --- | --- |
| Your file store, which is a bucket or a directory | The file's contents |
| Your database | The file's name, size, and owner |

Plan capacity for the uploaded bytes on the bucket or directory, and expect the database to carry only those descriptive details for each file. This arrangement applies only once the Files API is turned on.